`ToolAnnotations` is an interface in version 2026-07-28 of the Model Context Protocol (MCP) specification. It holds additional properties that describe a `Tool`, the definition of a tool that a client can call, to clients. A tool definition carries it in the optional `annotations` field, next to fields such as `name` and `inputSchema`. Every property inside it is a hint and may not describe the tool faithfully.

```json
{
  "name": "get_current_time",
  "description": "Returns the current server time",
  "inputSchema": {
    "type": "object",
    "additionalProperties": false
  },
  "annotations": {
    "readOnlyHint": true
  }
}
```